An on-call engineer named Ilse spends a long night debugging with a chat tool built on the Claude API. When the tool trims its history into a summary, her exact error text turns into "a connection problem," which is useless for further diagnosis.

The fix is a list of things that the summarizer must never lose. The session memory prompt in the Claude Cookbook's "Session memory compaction" recipe (Python, `claude-sonnet-4-6`), which asks Claude to compress a conversation into a structured summary, contains one:

```
<preserve-rules>
Always preserve when present:
- Exact identifiers (IDs, paths, URLs, keys, names)
- Error messages verbatim
- User corrections and negative feedback
- Specific values, formulas, or configurations
- Technical constraints or requirements discovered
- The precise state of any in-progress work
</preserve-rules>
```

Adding this block to the tool's summarization prompt tells Claude to keep Ilse's error message unaltered, along with hostnames, settings and her half-finished fix.